**The invalid model identifier example**

The chatbot example in the Claude with Amazon Bedrock course shows automated debugging with Claude finding a root cause. Claude discovered that the production environment was using an invalid model identifier. The cause was a typo in a model ID that was referenced only in production configuration. After identifying the issue, Claude found the correct model ID format and updated the configuration file.